**An alert rule that pages someone for successful sessions**

A team wires an alarm to fire each time a Claude Managed Agents session reports that it has permanently ended, and the alarm goes off for jobs that worked as intended. The cause is the meaning of the event they chose. Completion produces it, and an ending in error produces it too, so receiving it proves only that the session is irreversibly unusable. The event is `session.status_terminated`, and it should not be counted as evidence of failure.